**I'm about to add the vidIQ plugin to Claude. What comes in it?**

Seven components are listed under "What's included" for the vidIQ plugin in the Claude plugin marketplace:

- vidiq-channel-audit audits a YouTube channel.
- vidiq-comment-insights mines YouTube comments for audience research.
- vidiq-competitor-watchlist audits a channel's competitor watchlist.
- vidiq-get-started handles setup and troubleshooting.
- vidiq-new-upload-review assesses a new upload.
- vidiq-next-video-planner ranks ideas for the next video.
- vidiq-mcp-specialist researches opportunities and routes requests to the right workflow.

The channel audit, the watchlist audit and the next-video planner are each described as working on an authorized YouTube channel.